**Q: I'm reading the CONTRIBUTING-skills.md template in anthropics/single-agent-loop-kit. Am I right that the domain teams own the skills, while tools go to whoever runs the underlying API?**

That's right. The template's ownership table assigns each skill, together with its eval, to the domain team, and it requires one named person to be responsible. Owning a skill therefore includes owning the eval that tests it. Tools follow a different rule: each tool belongs to the team that owns the API behind it. Both assignments sit apart from the central agent team, which in the same table holds the system prompt, the shared end-to-end eval, and the review of new skills, tools and evals.